The KMS key for a self-built customer-owned storage bucket in Enterprise Frontier Safeguards (beta) is the Amazon S3 bucket's default encryption key. Create it as a single-region, symmetric key with rotation on, in the bucket's AWS account and region. Copy the key policy from the CloudFormation template that the Claude Console's **Connect storage** dialog provides. That policy lets your account administer the key, and it lets Amazon S3 call `kms:GenerateDataKey` for this account and this bucket so that S3 Inventory can deliver its daily reports.